**Decision Guide: Does Claude in Microsoft Foundry Fit an Azure-Based Organization?**

Work through these questions when your organization is deciding whether to reach Claude models through Microsoft Foundry, where they are available in public preview.

**Are you an Azure customer with something to ship?** The Foundry integration is where Azure customers can build production applications and enterprise agents on Claude. If that describes your organization and your goal, continue.

**Do you have a Microsoft Azure Consumption Commitment?** This commitment is usually abbreviated MACC. Claude in Microsoft Foundry is MACC-eligible, which matters to any finance team that is tracking such a commitment.

**Would a new vendor approval slow the project down?** Claude in Foundry runs under the Azure agreements and billing that you currently hold. Because of that, a separate vendor approval is unnecessary.

**Do you need to know the support terms before you commit?** Open your Foundry agreement. It is the place to find the specifics, including support channels, service-level agreements (SLAs), and escalation protocols.

**Is public preview acceptable for this project?** Confirm this with the people who own the decision, since preview is the release stage of the offering.

An organization that is an Azure customer, holds a MACC, wants to avoid another approval cycle, and accepts preview status has a good match in Claude on Microsoft Foundry.